Deciding whether to exit the shadow period should be "a lookup, not an argument," according to Anthropic's On-Call Kit, so a streak column records the running count of helpful diagnoses. Partially correct (⚠️) grades keep the count going, while wrong (❌) or harmful (🚫) grades reset it and require the proposed playbook diff, or a link to it, in the row. Rule 8 of the kit's CLAUDE.md has Claude add each row unasked once grading concludes, alongside date, incident, grade, grader and a one-line note. The append-only file is `eval/shadow-log.md`.